**Q: Zoom Video SDK, Windows, cloud recording: what do I call, and in what order?**

The Windows cloud recording example in the Zoom plugin, from Anthropic's knowledge-work-plugins repository, lays out four steps:

1. Check `canStartRecording()` to find out whether recording can begin.
2. Start the recording with `startCloudRecording()`.
3. Handle consent in the `onCloudRecordingStatus()` callback.
4. Stop the recording with `stopCloudRecording()`.

Steps 1, 2 and 4 are calls your code makes on the SDK's recording helper, `IZoomVideoSDKRecordingHelper`. Step 3 is different: `onCloudRecordingStatus()` is a callback you override in your `IZoomVideoSDKDelegate` class, and it receives the recording status along with a consent handler.